**Finding out why a compliance review case closed**

A compliance review case in the Claude API (beta, `GET /v1/compliance/review/cases`) currently ends in one of three ways. Anthropic logs a response, giving `responded`; the response period expires unanswered, giving `window_ended`; or Anthropic stops the case early, giving `ended_by_anthropic`. Closure is permanent, the recorded cause stays fixed, and clients need to handle causes added later. The cause is the `type` of `reason` inside the case's `status` object when that object has type `closed`. A case still awaiting a response has type `open`.

```json
"status": { "type": "closed", "reason": { "type": "window_ended" } }
```